**I'm new to skills on the Claude API. I just want the newest version of my skill. Do I have to look up its version ID first?**

No lookup is needed. The Get Skill Version endpoint, `GET /v1/skills/{skill_id}/versions/{version}`, takes a string for `version`, and that string can be a version ID or the literal `latest`. Passing `latest` returns the skill's most recent version, while a version ID returns that particular one.

```bash
curl https://api.anthropic.com/v1/skills/$SKILL_ID/versions/latest \
    -H 'anthropic-version: 2026-10-21' \
    -H "Authorization: Bearer $ANTHROPIC_API_KEY"
```

One exception applies to how versions are named: requests that carry the `skills-2025-10-02` beta header address versions by their Unix epoch timestamp instead.